A teaching assistant, Lena, is reviewing a workshop folder that ships with its own answers and its own test script. She asks what tells the coding assistant not to copy the answers or rewrite the test.

The CLAUDE.md of "Ship Your First Managed Agent", the Claude Managed Agents workshop in anthropics/cwc-workshops, has rules for both. Claude Code is told to edit `agent.py` only. The exceptions are the optional prompt, memory-seed and skill files, and those only when the participant asks. Four files are fixed: `provided.py`, `state.py`, `check.py` and `cleanup.py`.

On the answers, the rule reads: "Do not open `solutions/`. It is the answer key." Claude Code is to work instead from the stub comments in `agent.py` and from the installed `anthropic` package. A failing check therefore gets fixed in `agent.py`, with `check.py` left as it is.